An `agent` value in the `agent_with_overrides` form lets a single Claude Managed Agents session depart from the configuration stored on its agent. In the Anthropic Go SDK, that configuration sits in the agent object's `Model`, `System` and `Tools` fields, and a session can override them. The scope is narrow: an override holds for the session that carries it and for no other. The form also does not remove the need for an agent that already exists.